A PHP shop that sells custom bicycle parts wants an agent to check whether components fit together. The team has copied fragments from several examples and still can't tell what belongs in the long-lived setup and what belongs in each run. Claude Managed Agents (beta), with Anthropic-hosted tool execution and per-session sandboxes, has a guided start in Claude Code's `claude-api` skill:

```text
/claude-api managed-agents-onboard
```

The subcommand runs an interview. It explains Agent configs versus Sessions, templates an agent config, configures environments and tools, and sets up the session loop. At the end it emits runnable code for the project's language, PHP in this case. It also teaches the mandatory Agent (once) → Session (every run) flow: create each agent once with `model`, `system`, and `tools`, then reference it by ID.